**Caching's turned on, I think? Nothing in Claude's reply looks different, so how can I tell whether it's doing anything?**

Look at the usage data in the Claude API response. Two fields show how a prompt caching strategy is performing: `cache_creation_input_tokens` counts new tokens being written to the cache, and `cache_read_input_tokens` counts tokens retrieved from it. In the Python SDK, after a `client.messages.create` call returns `response`, print them like this:

```python
print(response.usage.model_dump_json())
```

A first request that writes to the cache reports created tokens and 0 read tokens. When a later request reuses the cached prefix, those tokens appear under `cache_read_input_tokens`. Compare the two values across consecutive requests to see whether your entries are being reused.